Before approving a pull request that jumps the company's Zoom integration up a whole version number, a senior reviewer at a logistics software firm wants a list of what could have changed underneath.

The SDK Upgrade Guide in the partner-built Zoom plugin, part of Anthropic's knowledge-work-plugins repository, supplies a breaking-changes checklist for major version upgrades, since major versions may contain breaking changes. It asks six questions. Has the initialization flow changed? Has the authentication method changed? Have event names or signatures changed? Have the required permissions changed? Has the minimum platform version changed? Are new headers, such as COOP/COEP, required?

The guide's own examples show two of these in practice: Meeting SDK Web 3.x must call `client.init()` before joining, and v3.x replaces `sdkSecret` with a server-generated `signature`.